**Q: I assumed the pre-commit hook for Claude Code slash commands rechecks every command file and lists all the failures. Is that how it works?**

It does neither. The `.git/hooks/pre-commit` script in the testing-strategies reference of the command-development skill (plugin-dev plugin) looks only at staged command files:

```bash
COMMANDS_CHANGED=$(git diff --cached --name-only | grep "\.claude/commands/.*\.md")
```

If that list is empty, it prints "No commands changed" and exits 0. Otherwise it runs `./scripts/validate-command.sh`, the structure validator, on each staged file in turn. The first file that fails makes it print an error naming that file and exit 1, so later files go unchecked. When all of them pass, it prints "✓ All commands valid".